A data analyst called Ngozi writes everything in Python. She has built a module of analysis tools and wonders whether a Claude Code plugin can run it directly, or whether she must switch languages.

She can keep Python. A Python Model Context Protocol (MCP) server can run over stdio, the server type in which Claude Code starts a local child process and talks to it through stdin/stdout. The plugin-dev mcp-integration reference, `server-types.md`, gives this configuration:

```json
{
  "python-server": {
    "command": "python",
    "args": ["-m", "my_mcp_server"],
    "env": {
      "PYTHONUNBUFFERED": "1"
    }
  }
}
```

Ngozi puts her own module name in place of `my_mcp_server`. She keeps the `env` entry, since setting `PYTHONUNBUFFERED` for Python servers is one of the reference's listed best practices for stdio.